Tired of approval prompts, a game studio's tools engineer wrote a small script that inspects shell commands and can wave them through. She wired it into the shared repository's settings. Now a teammate finds that Claude reviews his change but won't stay on the pull request afterward.

The teammate wants a watch, which is Claude Code's ongoing work on a pull request after `/ship`'s review or after `/steward` is typed. A watch doesn't start where a project's hook could approve commands. One example is a `PreToolUse` or `PermissionRequest` hook on shell commands, set in the checkout's `.claude/settings.json`, and the engineer's script is such a hook.

Claude's message names the file and says what to change, so the teammate follows it. He then types `/steward` to start the watch without a second review, or `/ship` if the message asks for that.